A developer has cloned Anthropic's GitHub repository anthropics/k12-teacher-skills and wants to know why a request for a second-grade lesson on melting ice comes out shaped so differently from a generic plan. She needs to find where the science-specific guidance lives.

It is in a reference file belonging to `k12-lesson-plan-creation`, the skill that builds classroom-ready, standards-aligned lesson plans. The file's full path is:

```
plugin/skills/k12-lesson-plan-creation/references/science.md
```

Its title is "Science — lesson pedagogy", and the skill loads it when the subject of the requested lesson is science. The file covers what to detect in the conversation before asking questions, how to ground the lesson in standards, how to branch on curriculum, and which lesson structure each grade band follows.